**What event sequence should my parser expect when the model switches mid-stream?**

*I parse the Claude API's raw stream myself. With server-side fallback on, I got a content block that opened and closed with nothing in it. Bug?*

If its type is `fallback`, that's expected. Server-side fallback retries a refused request on another model within one call. When the handover happens partway through a stream, you see these events in order:

1. `content_block_stop` closes the open block (index 0, for example).
2. `content_block_start` delivers the `fallback` block (index 1).
3. `content_block_stop` closes it, with no deltas in between.
4. `content_block_start` opens a new text block (index 2).

Read the `fallback` block's data from its start event. The feature is in beta, under header `server-side-fallback-2026-07-01`, on the Claude API and Claude Models on Google Cloud (Anthropic managed).